**Zoom Whiteboard for Claude: an overview**

Zoom Whiteboard for Claude is a plugin listed in the Claude marketplace. Its purpose is to let users create and manage AI-powered whiteboards in Zoom directly from Claude, and it brings Zoom's whiteboard collaboration into Claude conversations.

Three capabilities describe what the plugin does. The first is creating whiteboards from conversational context, meaning the material that has come up in the conversation with Claude. The second is generating whiteboards from Mermaid scripts. The third concerns whiteboards that already exist, which the plugin can list or retrieve on demand.

The marketplace listing also states a benefit. According to the listing, the plugin streamlines a workflow by turning Claude's insights and diagrams into visual whiteboards in Zoom, and in doing so keeps a team aligned and productive. This is the listing's own description of the plugin's value.

The plugin lists 16 tools, each a named operation such as `create_a_whiteboard` or `list_whiteboards`. Together they cover four areas of work: creating whiteboards; finding, updating and deleting whiteboards; managing the collaborators on a whiteboard; and working with a whiteboard's content. The words "create and manage" in the plugin's summary correspond to this spread, since one area deals with making new whiteboards and the other three deal with whiteboards, people and content after creation.